**What comes back after a project document is deleted**

After a project document has been permanently removed through the Claude API's Compliance API, the caller receives HTTP status 200 with a small JSON object. It contains three fields: `id` (deprecated, with the same value as the next field), `claude_project_document_id` and `type`. With placeholder IDs, the body looks like this:

```json
{
  "id": "id",
  "claude_project_document_id": "claude_project_document_id",
  "type": "claude_project_document_deleted"
}
```

That shape is the success response of the Delete project document endpoint, `DELETE /v1/compliance/apps/projects/documents/{document_id}`.